Carlos, a warehouse shift planner, has no interest in Claude's monthly recap and wants it off. He hesitates because, in the older Settings layout, he first found his evening boundaries through the recap's "Set quiet hours and breaks" link, and he fears they will vanish along with it. They will stay. Break reminders (nudges after a set amount of daily time) and quiet hours (light friction during reserved windows) work independently of the monthly recap. Turning the recap off does not clear them, and anyone can set them without ever opening a recap. Carlos manages both under Settings > Time and focus in the older layout, or Settings > Wellbeing otherwise. These controls are in beta on Free, Pro, Max, and Ultra plans.